**Q: I'm new to this. My Python MCP server is connected in the inspector, so where do I go to see my tools?**

Go to Tools. In the version 1 layout of the MCP Inspector, a navigation bar is available once you're connected, with sections such as Resources, Prompts and Tools. The Tools section is the place to view the tools your MCP server offers and to test them. Version 1 also made you click "List Tools" to fill the list. If you started the inspector with `mcp dev`, you now get version 2, whose Tools tab lists your tools without that button.